**Four properties of thinking blocks**

Thinking blocks are blocks that appear in Claude API responses when thinking is used. Four aspects define how an application works with them. Thinking blocks have summaries. They also have signatures. They can be delivered by streaming. Finally, an application can send them back to the Claude API, and Claude Platform sets documented rules for doing so, which the application follows when it returns them.